**Q: PayPal or Venmo for Claude? I use them for everything else.**

Neither works. Anthropic doesn't accept third-party payment processors such as PayPal or Venmo for Claude purchases, and a transaction attempted with an unsupported payment method will likely be declined. Pay with a credit card or a debit card instead, since both are accepted for all purchases. API accounts on monthly invoicing have one more choice, which is an ACH bank transfer. If an earlier attempt through a third-party processor was declined, switch to one of these accepted methods and try the purchase again.